**Instructions are in the repository, but the agent never mentions them**

Lena, a DevOps engineer, committed her deployment instructions to `skills/deploy/SKILL.md`, mounted the repository, and found that her agent listed no such procedure.

The cause is the folder layout. Claude Managed Agents (beta `managed-agents-2026-04-01`, Anthropic-hosted `anthropic_cloud` environments only) scans a mounted GitHub repository for skills, which are instruction folders, when a session starts. The scanner announces only `.claude/skills/<name>/SKILL.md` at the repository root, one directory per skill. These three layouts are ignored:

- `.claude/skills/SKILL.md`, a bare file with no subdirectory
- `.claude/skills/a/b/SKILL.md`, nested one level too deep
- `skills/<name>/SKILL.md`, missing the `.claude` parent

Lena's file matches the third case. She moves it to `.claude/skills/deploy/SKILL.md`, pushes the change to the branch she checks out, and creates a new session, since the scan runs only at session start.